Carlos, a student, quit Claude Code while a homework session was still linked to his phone. The next morning he wants to keep working in that same conversation from the bus.

He had linked it with `/remote-control`; starting with `claude --remote-control` is handled the same way. Both use Remote Control, which ties a local Claude Code session to claude.ai/code and the Claude app. To restore such a session, he resumes the conversation in the place he started it. For a terminal session, either command works:

```bash
claude --continue
claude --resume
```

Had he started in the Desktop app or VS Code, he would resume there. If Remote Control were off after resuming, running `/remote-control` would reattach the conversation to the claude.ai session it already has.